**Why a logged Bash command in Claude Code is longer than what Claude ran**

A wrapper script that records Claude Code's Bash tool calls will see environment setup in addition to the command Claude chose to run. That is expected: for Bash tool calls, Claude Code assembles a complete shell invocation and hands the entire thing to the wrapper as its `$1` argument. The behavior belongs to `CLAUDE_CODE_SHELL_PREFIX`, the environment variable that puts a logging or auditing prefix around spawned shell commands.